# Tenant view or org view: choosing where to configure Claude for Government

A tenant administrator in Claude for Government is responsible for setting and enforcing product settings across all organizations in the tenant, and the tenant-level Config page exists for that role. The same administrator can also reach an individual organization's Config page. The choice between the two depends on how far the change should reach.

| Your goal | View to use | How to get there |
|---|---|---|
| Set or enforce a product setting across every organization | Tenant view | Go to **Settings > Config** |
| See how a tenant-level change would affect each organization | Tenant view | Go to **Settings > Config** and preview the change |
| Act on behalf of one organization | Org view | Select **Switch to org view**, choose the organization, go to **Settings > Config** |

Take a tenant with three organizations. The administrator is considering a new value for a setting and wants to know what it would mean for each of the three. That question is answered in the tenant view of the admin portal, where the Config page can preview the effect of a change on each organization.

Suppose the administrator then decides that only one of the three organizations should be adjusted. That task belongs in org view. After selecting **Switch to org view** and choosing that organization, **Settings > Config** opens the organization's Config page, and the administrator works there on its behalf.